**`zoom-general` as the fallback route**

`zoom-general` is the skill that receives unknown or low-signal prompts, according to the error handling expectations in its routing reference within the partner-built Zoom plugin (anthropics/knowledge-work-plugins). A signal is an intent the router detects from keywords. Such a prompt is expected to come back with one clarifying question. The TypeScript example router adds that question to `needsClarification` whenever the primary skill is `zoom-general`:

```ts
if (primarySkill === 'zoom-general') {
  needsClarification.push('Do you need SDK embed behavior, API resource automation, or event ingestion?');
}
```